Build logs at a ski resort operator are visible to every vendor with a login, and one log turns out to contain the secret that the company's cluster uses to connect its MCP tunnel in Claude Enterprise. The developer behind the lift-maintenance assistant plans to delete the log and move on.

That secret is a connect token, and deleting the log does nothing about copies already made. Whoever copied it could take requests meant for the resort's MCP servers.

The leak response has three parts. An Owner (Owner or Primary Owner) revokes the token on the tunnel's page, which disconnects each cluster or host using it until a new token arrives. The engineer and the Owner then check the tunnel's certificates and tokens for changes. Finally, the Owner creates a new connect token for each affected cluster or host, and the engineer deploys it.